The cluster behind a podcast-editing app follows a house naming scheme, and a developer wants her Kubernetes Secrets to match it, down to calling the key `token`. She is supplying credentials by hand so Claude can reach an internal MCP server.

The Anthropic Helm chart for MCP tunnels (research preview on Claude Platform) needs two Secrets in manual mode, `setup.enabled: false`. She may rename the Secrets, but the chart reads fixed keys: `tunnel-token` in one, `tls.crt` and `tls.key` in the other. With the `mcp-tunnel` namespace created, she runs:

```bash
kubectl -n mcp-tunnel create secret generic mcp-tunnel-token \
  --from-literal=tunnel-token='eyJ...'
kubectl -n mcp-tunnel create secret generic mcp-tunnel-cert \
  --from-file=tls.crt=data/tls.crt \
  --from-file=tls.key=data/tls.key
```

The token comes from the Claude Console, and the TLS files are her server certificate and key. Whatever names she picks go into `values.yaml`:

```yaml
external:
  tunnelTokenSecretName: mcp-tunnel-token
  serverCertSecretName: mcp-tunnel-cert
```